Months ago, a developer pinned the Anthropic TypeScript package in an e-commerce returns bot and never touched it again. Now the shop wants a person to approve large refunds before the bot's refund tool fires, and the developer plans to adopt Anthropic's reference custom tool loop for Claude Managed Agents, the example client for tools run by the developer's code.

The version comes first. The loop needs `@anthropic-ai/sdk` 1.19.0 or later, because 1.19.0 is the first version with permission policies on custom tools. With those policies, a custom tool call carries an `evaluated_permission` on its `agent.custom_tool_use` event: the client runs it on allow, seeks approval on ask, and does nothing on deny, since the server answers a denied call itself. The package installs with this command, and the resolved version should be checked against 1.19.0:

```bash
npm install @anthropic-ai/sdk
```